Incomplete or misplaced client results are caught first when you continue a Claude API turn that mixes server tools with your own tools. Perhaps an introduction precedes the results, perhaps one of several client calls went unanswered, or perhaps the message has no results at all. Each case fails earlier than the error about an unresolved server tool call, with the client tool error that starts:

```text
`tool_use` ids were found without `tool_result` blocks immediately after: toolu_...
```